**Is `"-replace=terraform_data.first_external_id"` a safe way past the id check on a working EFS bucket?**

Not once "Test setup" has passed in the Claude Console. In the S3 Terraform file for Enterprise Frontier Safeguards (EFS), that resource creates nothing in AWS. It only remembers the first apply's ids in Terraform state:

```hcl
resource "terraform_data" "first_external_id" {
  depends_on = [aws_s3_bucket.retention]

  input = local.external_id
  lifecycle {
    ignore_changes = [input]
  }
}
```

`local.external_id` is built from `organization_id` and `user_profile_id`, and the bucket policy checks later applies against the stored value. Passing new ids with `-var` plus that flag overrides the check, but the IAM role names derive from those ids. The roles get replaced, and Anthropic can no longer reach the bucket. If the stored ids are right, rerun with them.